Code Mode is off by default in Claude Code, so a user has to opt in before it takes effect. The feature, in which Claude writes JavaScript that calls tools and reads back only what it needs, is experimental. Anthropic warns that it may change or be removed in any release. That warning appeared in the changelog entry of November 12, 2026, which labeled Code Mode as a beta.